`ctx.request_context.lifespan_state` is where a FastMCP tool finds lifespan resources in the Python guide of Anthropic's mcp-builder skill (anthropics/skills repository). Lifespan resources are items that persist across requests to an MCP server, yielded at setup as a dict like `{"db": db, "config": config}`. A tool declares a `ctx: Context` parameter and looks an item up by its key, as `query_data` does for the database connection:

```python
@mcp.tool()
async def query_data(query: str, ctx: Context) -> str:
    '''Access lifespan resources through context.'''
    db = ctx.request_context.lifespan_state["db"]
    results = await db.query(query)
    return format_results(results)
```